**Worked example: tracing two Bash commands through a redaction hook in Claude Code**

A PreToolUse hook runs before a tool call in Claude Code and receives JSON describing that call. For the Bash tool, the command about to run is in `tool_input.command`. This example follows two commands through a hook script built on the `jq` filter below.

```bash
jq 'if (.tool_input.command // "" | test("sk_live_\\w+")) then {
  hookSpecificOutput: {
    hookEventName: "PreToolUse",
    permissionDecision: "ask",
    permissionDecisionReason: "Replaced a live key with a placeholder",
    updatedInput: (.tool_input | .command |= gsub("sk_live_\\w+"; "REDACTED"))
  }
} else empty end'
```

**Command one: `git status --short`.** The filter evaluates `.tool_input.command // ""` and tests the result against the regex `sk_live_\w+`. Nothing matches, so the else branch yields `empty` and the hook prints no output.

**Command two: `curl -u sk_live_abc123: https://example.com`.** This time the test succeeds. The filter takes the complete `.tool_input` object and updates only its `.command` field, where `gsub` produces `curl -u REDACTED: https://example.com`. Starting from the full object matters because `updatedInput` replaces the whole tool input. Any field that is not echoed back is lost.

Claude Code then presents the rewritten command for approval, since the decision is `ask`.

**What a blocking hook would have done.** Returning `deny` for command two would have refused the call, and nothing would have run. Redaction takes the other route: it rewrites the call so that the command executes with the secret removed. A hook can enforce that substitution every time the pattern appears.